**What eligibility for Enterprise Frontier Safeguards can unlock**

Enterprise Frontier Safeguards eligibility on Amazon Bedrock can qualify a customer's own use of Claude Opus 5.6 for zero data retention, and no Amazon S3 bucket is required for this. Eligibility alone is not something to rely on: confirm with AWS that zero data retention is actually on for the account first. A customer with a bucket already connected should ask AWS whether that bucket receives Claude Opus 5.6 data. The Cyber Verification Program sets separate requirements of its own.